**Q: What permissions will I be accepting for Claude for Outlook? And I heard there's a 72-hour wait after consent before anything works.**

The Microsoft Graph admin consent screen for Claude for Outlook lists four permissions:

- `Mail.ReadWrite`
- `Calendars.Read`
- `User.Read`
- `offline_access`

The 72-hour figure belongs to a different step. Only the rollout of the add-in itself can take up to 72 hours. The consent grant takes effect immediately.

Once a Global Administrator or Cloud Application Administrator selects Accept, everyone in your organization can use Claude for Outlook without additional Microsoft prompts.